**Now that Claude checks its own code with the security-guidance plugin, we can drop our CI scanners, correct?**

Keep them. Claude Code's security-guidance plugin is one layer in a defense-in-depth approach, where several checks back each other up. Its role is the earliest stage: it catches common vulnerabilities in code that Claude writes while that code is still in the editor, and they get fixed in the same session.

It isn't a guarantee, and it doesn't replace later checks. The review model can miss issues, and none of the layers block writes or commits.

Your static analysis and dependency scanners in CI also do work that the plugin doesn't attempt: language-specific rules, supply-chain checks, and policy enforcement.